**The holdback: one full pass and two removal rounds**

The holdback in a measured latency search on a Claude API workload is money reserved for the final re-run. It covers one fresh full pass (a run over the whole eval, less any tasks set aside) plus two rounds of removing each kept change once. The plan is cut before the holdback is. When the remainder can't fund everything, the first spending goes to the single-request, log and count routes, with caching first, and the next to the quick first pass over the model configurations.